An infrastructure engineer, Omar, supports three business units: one calls Anthropic directly, one uses Claude Platform on AWS, and one uses Claude on Google Cloud, Anthropic managed. He has been keeping three payload templates for setting up team spaces and suspects two are redundant.

In the Claude API's Create Workspace examples (beta API reference), all three platforms send the same JSON body, while the URL and authentication differ:

```json
{
  "name": "Workspace Name",
  "display_color": "#6C5BB9",
  "external_key_id": "ekey_01SDCCSbTxrXDpWc1phhtcfK",
  "tags": {"env": "prod", "team": "platform"},
  "user_profile_id": "uprof_01SDCCSbTxrXDpWc1phhtcfK"
}
```

Omar can share one template, with care around `external_key_id`. That optional field names a customer-managed encryption key (CMEK) configuration, requires CMEK to be enabled for the organization, and is write-once: an attached key cannot be detached or replaced. On Claude Platform on AWS, the value for an AWS KMS key is the key's ARN.